**`between_tools`: the Claude Sonnet 5.5 route to update text**

Setting thinking `type: "between_tools"` on Claude Sonnet 5.5 (`claude-sonnet-5-5`) makes the Claude API return progress update text with no beta required. Progress updates are the notes Claude writes ahead of tool calls. In this mode the response carries no reasoning blocks, and any `thinking` block that has text is an update. The other way to get that same identification rule is `display: "updates"`, which does need the `thinking-display-updates-2026-08-18` beta.